**Q: We use artifacts. Must `*.frame.claudeusercontent.com` be in the Allowed domains list of our Claude Code cloud environment?**

Not for ordinary reading. When the **Allowed domains** list leaves that host out, Claude Code reads artifact content through the cloud session's connection to Anthropic instead.

Keep the host in an allowlist in two situations:

* **Sessions open another organization's public artifacts.** Claude Code fetches those directly from the host, so add it to the environment's list at **Limited** network access.
* **You're configuring the local CLI or a self-hosted runner.** Keep the host in that allowlist.

For the first case, the entry in **Allowed domains** is:

```text
*.frame.claudeusercontent.com
```